Workspaces don't exist on Amazon Bedrock, its bedrock-runtime variant included, or on Claude Models on Google Cloud (Google managed). A retry token issued with a refusal on those platforms is therefore bound to the caller identity. The Anthropic managed Claude Models on Google Cloud, Microsoft Foundry, Claude Platform on AWS and the Claude API carry the same feature. Across all of these, it's the beta named fallback credit (`fallback-credit-2026-07-01`), which lowers the cost of a Messages API retry on another model.